How broad should a scientist make the statement of a research problem? One answer balances two demands: enough generality that the problem is interesting and ties to a broad principle, and enough specificity that it is distinctive and tractable, with clarity required throughout. This guidance appears in the Bio-Research plugin from the anthropics/knowledge-work-plugins repository, under Skill 8, Integration and Synthesis, of the scientific-problem-selection skill.